**Pass criteria in `run-checks.md`**

`run-checks.md`, an example Claude Code plugin command in the plugin-dev plugin's command-development skill (anthropics/claude-plugins-official), judges results by a different standard in each environment. Production requires every check to pass with zero critical issues. Staging allows warnings but no critical issues, and development looks at blocking issues only. The prompt finishes by asking Claude for a status report and a proceed or block recommendation.

```markdown
**Production:** All checks must pass with zero critical issues
**Staging:** No critical issues, warnings acceptable
**Development:** Focus on blocking issues only

Report status and recommend proceed/block decision.
```